Kwame's homemade script calls a tool on a remote Model Context Protocol (MCP) server. The JSON body is complete, with `"priority": "high"` in the arguments, yet every call comes back refused.

SEP-2243, the MCP proposal created 2026-02-04 on header standardization for the Streamable HTTP transport, explains the symptom. The tool's schema marks `priority` with `"x-mcp-header": "Priority"`, which means the value must be mirrored into an HTTP header. A client that leaves the header out while the value is in the body is non-conforming, and the server MUST reject the request. Rejections for missing or invalid custom headers use HTTP `400 Bad Request` together with JSON-RPC error code `-32001` (`HeaderMismatch`).

Kwame's fix is one added line:

```http
Mcp-Param-Priority: high
```

SEP-2243 has reached Final status and does not reflect later protocol changes; the current MCP specification is authoritative.